CodeWords, the Claude marketplace plugin for building AI agents and automations by chatting, provides seven service tools:

- `edit_service`
- `deploy_service`
- `validate_service`
- `view_service_code`
- `list_service_implementations`
- `set_active_implementation`
- `list_user_services`

The plugin's marketplace listing gives these names within a list of 20 tools, next to its workflow tools, its tools for user secrets, and four others.